**Q: I figured the server normalizes a memory's text before hashing it, so a SHA-256 I compute on my machine wouldn't match `content_sha256` on `anthropic_beta_bedrock_memory`. Am I right to avoid local hashes?**

That belief is mistaken: the server applies no normalization. In the Anthropic Terraform provider, the read-only `content_sha256` attribute of `anthropic_beta_bedrock_memory` is the SHA-256 digest of the UTF-8 bytes of `content`, written as 64 lowercase hex characters.

Clients can therefore compute the same hash locally. A local hash works for staleness checks, and it also works as the value for a `content_sha256` precondition on update, which is a condition that the stored memory must meet before the update applies.